To avoid duplicate reports, anyone with a bug to report or a feature to suggest should first look through the issues that are currently open and those that were recently closed. If no one has raised the matter, it goes into the GitHub issue tracker. This instruction comes from the CONTRIBUTING.md file for the Amazon Bedrock edition of Anthropic's Prompt Engineering Interactive Tutorial, kept in the anthropics/courses GitHub repository.